Why is it safe to append text fragments as they arrive from a Claude Managed Agents (beta) stream and drop them when the finished message lands? Fragments (`event_delta` events) appended in order per `(event_id, index)` always match the beginning of the buffered event's `content[index].text`, though they may not reach its end. A connection also announces each `event_id` with `event_start` once at most, and sends nothing for that `id` after the buffered event. Those two promises support the live-preview technique named accumulate-and-reconcile.